An administrator who edits organization settings for Claude Code can expect most edits to reach open sessions at the hourly check, with no restart needed, because signed-in sessions look for new settings once an hour and every launch fetches a fresh copy. Edits to the provider or gateway connection, the **Model list**, or the OpenTelemetry export behave differently: a running session keeps the old values until the developer starts Claude Code again. This timing applies to settings administered in the Enterprise Admin Console, for developers signed in to that organization.